**Getting macOS to ask for microphone access again**

A fresh permission prompt is what Claude Code voice dictation needs when the terminal is absent from System Settings → Privacy & Security → Microphone on macOS. That prompt appears when you start Claude Code and run `/voice`, and you answer it by allowing access. Two things must happen beforehand, in order. The terminal's permission is reset, and then the terminal is fully quit with Cmd+Q and relaunched. The reset is this command, where `<bundle-id>` stands for the terminal's identifier:

```
tccutil reset Microphone <bundle-id>
```